**What does `internal` actually do to a workspace?** *I'm writing the change description for an Admin API update and want to state the effects correctly.*

The effect depends on which fields of `inference_data_privacy` you set. With `safeguards_storage` on `{"type": "internal"}`, the workspace leaves Enterprise Frontier Safeguards (EFS, in beta). After the change takes effect, new Sealed Safety Data from that workspace goes to Anthropic-managed storage instead of your customer-owned bucket. The exception is a workspace that returns to Legacy Zero Data Retention (ZDR).

With `transcripts_storage` on `internal` as well, your bucket receives no more Transcripts or Safety Case files from that workspace. If `transcripts_storage` names your bucket, list both fields in the change description.